**A limit shared by both Bedrock providers**

Claude Desktop on 3P, the third-party inference deployment of the app, can reach Claude models through the standard Amazon Bedrock provider or through Amazon Bedrock Mantle, which authenticates with a bearer token instead of the AWS SigV4 credential chain. Switching between the two does not change one gap, because the feature is unsupported on both. That feature is server-side Web Search.